**Where do I turn on centralized management for Claude?**

Go to admin.claude.com and start setup. Centralized management is generally available on Enterprise plans on the web, and Anthropic's Claude changelog lists it under the IT and admins department. Enrolling places a parent organization above your company's Claude Enterprise and eligible Claude Platform organizations, and that parent then manages domains, single sign-on, directory sync (SCIM) and related security settings. Before you finish, keep in mind that enrollment can't be undone, so the decision is permanent once your company enrolls.